Tomasz, a sales engineer, doesn't want to re-explain his accounts and preferences after moving from claude.ai to Claude Desktop on third-party (3P), the mode that uses his company's own inference provider. He has started pasting what Claude remembered about him into a text file.

The claude.ai import wizard can carry that memory over. In Claude Desktop 20.10192.0 or later, when the export contains memory, the **Review** step shows a **Bring Claude’s memory too** checkbox. Its starting state depends on the path: selected after signing in to claude.ai, cleared after choosing a downloaded file. Tomasz chose his own `.zip`, so he selects the checkbox before clicking **Import**.

The checkbox should be selected only for an export that the user made personally, because Claude uses imported memory right away in chats, tasks, and scheduled tasks. If the administrator has turned memory off, no memory is imported.